**Change request review: "Enable sandbox files in staging and production"**

*System:* self-hosted Claude Managed Agents, sandboxes on Kubernetes. The Files API (in preview) is already on with a bucket as its file store. The request adds file copying, which lets attached files reach a sandbox and lets clients download what the agent writes.

*Proposed plan:* set `sandbox.files.enabled` to `true` in the staging sandbox values file, push the `cma-filesync` image, and run one Helm upgrade.

*Reviewer's comments*

**The plan covers one environment, not two.** The setting belongs in each environment's sandbox values file, and the sandbox chart is upgraded separately for each, using that environment's own release name, namespace, values files and `--set` options. The pattern is:

```bash
helm upgrade cma kubernetes/chart --namespace cma -f cma-values.yaml --wait
```

**Disk is unaddressed.** Raise `sandbox.workspace.size` until it can hold three things together: the files attached to a session, the session's outputs, and its working directory.

**The resource estimate is missing.** Copying puts one more container in every sandbox pod, and that container raises the pod's limits by 0.5 CPU and 128 MiB of memory. Twenty concurrent sandbox pods would add 10 CPU and 2,560 MiB in limits.

**Blocking: the team's custom sandbox image predates this release.** All sandbox images, ours as well as the standard ones, must be built with the scripts and `ant` version in the release's archive before copying is switched on. With an earlier image, new sandbox pods fail to run any session, including sessions that use no files.

**Add a note for users.** Sessions that already have a sandbox won't get copying. Anyone who needs it has to start a new session.